Exporting a Claude API key into a shell changes nothing for SDK code that calls Claude Models on Google Cloud (Anthropic managed). The beta Google Cloud clients skip `ANTHROPIC_API_KEY` and `ANTHROPIC_AUTH_TOKEN`, and they don't take their URL from `ANTHROPIC_BASE_URL` either. Looking for a new key in the Claude Console is a dead end too, since keys can't be issued for this organization. The credential that does the job is a Google access token, which the clients obtain from Application Default Credentials for an identity holding `roles/claude.user`.